A shipping company prototyped a route-quote tool with Claude Mythos 5.1 on the Claude API. Claude writes a script that asks every carrier for a rate and returns the best offers. Now the company plans to move the tool to Claude Platform on AWS.

The prototype relies on programmatic tool calling, where Claude calls your tools from code in a code execution container. On Claude Platform on AWS, no Claude Mythos model is listed for this feature.

The company has two options. It can keep the model and choose a platform that supports it: Claude Mythos 5.2, Mythos 5.1 and Mythos 5 work through the Messages API on the Claude API, Claude Models on Google Cloud (Anthropic managed), and Microsoft Foundry (hosted on Anthropic). Or it can move to Claude Platform on AWS with a model supported there, such as Claude Opus 5.6 or Claude Fable 5.2.